A company may have more than one Claude Console organization on the same email domain. When each of them is discoverable, someone signing up with a business address on that domain is shown every one of them, and the decision about which to join belongs to that person. This is how organization discovery behaves with a shared domain. The feature has to be enabled by an Admin, and organizations using single sign-on (SSO) can't use it.